**Q: We prototyped an agent with cloud sandboxes on the Claude API and may move it to AWS next quarter. Will the feature still be there, and is it any further along in release on one platform?**

Yes, it's there, and at the same stage. Claude Managed Agents cloud sandboxes can be used from three platforms:

- Claude API
- Claude Platform on AWS
- Claude Models on Google Cloud (Anthropic managed)

Each of the three carries beta status. Moving from the Claude API to Claude Platform on AWS keeps you on a beta feature, and so would choosing Claude Models on Google Cloud (Anthropic managed). Cloud sandboxes are also in beta on every model, with `managed-agents-2026-04-01` as the required beta header.